**Developer > Configure Third-Party Inference…** opens the in-app configuration window of Claude Desktop, where an administrator sets up Claude Desktop on 3P for Anthropic's Claude API:

1. Open the window on an evaluation device.
2. In the **Connection** section, set **Inference provider** to **Claude API**.
3. Set **Credential kind** to match the chosen authentication approach (Claude Console sign-in, static API key, or credential helper).
4. Click **Export** to produce a `.mobileconfig` file for macOS or a `.reg` file for Windows, then deploy the file with MDM (mobile device management).